**Amazon Bedrock and Claude Platform on AWS are both AWS, so can I reuse the same signing setup for Claude count_tokens calls?**

Only partly. Both platforms authenticate the beta count_tokens request with AWS SigV4 signing, but each signs for its own service name, which is the last part of curl's `--aws-sigv4` value:

```bash
# Amazon Bedrock
--aws-sigv4 "aws:amz:$AWS_REGION:bedrock-mantle"

# Claude Platform on AWS
--aws-sigv4 "aws:amz:$AWS_REGION:aws-external-anthropic"
```

One header differs as well. The Claude Platform on AWS example request sends `anthropic-workspace-id: $ANTHROPIC_AWS_WORKSPACE_ID`, and the Bedrock example has no such header. The parts that look the same in both are `--user "$AWS_ACCESS_KEY_ID:$AWS_SECRET_ACCESS_KEY"` and the `x-amz-security-token: $AWS_SESSION_TOKEN` header.